An administrator who later wants to review how Anthropic used an Azure Key Vault key will find an audit trail only if logging was configured on the vault. For Claude's customer-managed encryption keys (CMEK), this logging belongs on the checklist to complete before setup, since Anthropic's key operations go unrecorded without it. What the vault must have is a diagnostic setting covering the log category named `AuditEvent`.